One system message per handled message is how Claude hears about mid-conversation tool changes from the tool runner in Anthropic's Go SDK. It lists the changes in call order and normally sits directly after the tool results of that turn; when the changes precede the first request, it comes after the opening message you supplied. Once the final message has arrived, further changes go nowhere. Delivery is postponed after a `pause_turn` message or when the runner begins by resuming a stopped turn. This batching covers `AddTools`, `AddToolParams`, `RemoveTools` and `RemoveToolsByNames`, which require the `inline-tools-2026-09-15` beta.